Player chat in a multiplayer card game is screened by a banned-word list that one developer wrote years ago. Harmless messages get blocked for containing an unlucky string of letters, while insults with creative spelling slip through. She wants a better way to decide what stays visible.

Claude Platform treats this as content moderation, one of the common use cases with its own production guide from Anthropic. Claude can perform content filtering and also general content moderation, so it fits both the narrow task of screening messages and the studio's wider moderation work. The developer would have Claude carry out the filtering that the word list handles today. Her starting point is Anthropic's content moderation guide, which covers techniques and best practices for using Claude in this role.